**Q: Our infrastructure is all on AWS and we don't have an LLM gateway. What does connecting the Claude Office add-in to Bedrock involve?**

You would use the `bedrock` path in the direct cloud setup provided by the `claude-for-msft-365-install` plugin. On that path the Claude Office add-in calls AWS Bedrock directly, with no gateway in between. Provisioning consists of two AWS pieces: an IAM OIDC provider and an IAM role. The path's manifest keys are `aws_role_arn`, which identifies the role, and `aws_region`. Bedrock also needs `entra_sso=1` in the manifest, because the add-in acquires the user's Entra ID token to authenticate that flow.